**Some of our developers used Claude Code with Amazon Bedrock before. I assumed the Claude for Government setup would force everyone to the gateway sign-in, but one laptop just kept using Bedrock. Why?**

That laptop still has its earlier provider selection. A cloud provider chosen in a user's environment or Claude Code settings, such as Amazon Bedrock, applies whenever Claude Code has no Claude for Government gateway sign-in for that user. This happens, for example, before the first sign-in or after a sign-in expires. In that state the Claude Code command-line tool uses the provider instead of requiring the gateway sign-in, so the organization's settings aren't delivered.

Remove the provider selection from every device you set up for Claude for Government, where Claude Code is in early access.